**Q: What threshold does the Zoom plugin's Windows example treat as a poor connection?**

It treats `Conn_Quality_Bad` or anything lower as poor. The Meeting SDK for Windows service quality example in the Zoom plugin for Claude (Anthropic's `knowledge-work-plugins` repository) makes the check inside `onUserNetworkStatusChanged`, the callback that reports quality for all users. There, `level` is a `ConnectionQuality` value and `typeStr` is a label such as "Audio", "Video" or "Share":

```cpp
// Alert user if quality is poor
if (level <= Conn_Quality_Bad) {
    std::cout << "[WARNING] Poor " << typeStr << " quality detected!" << std::endl;
}
```

The enum begins with `Conn_Quality_Unknown`, `Conn_Quality_Very_Bad` and `Conn_Quality_Bad`, in that order, so all three satisfy the comparison. `Conn_Quality_Not_Good` comes next and does not trigger the warning.